An access record shows `organization_uuid` as `null`, and you need to know which organization's security controls were read. That `null` is expected whenever a key for the parent organization called the Compliance API's Security posture endpoint, `GET /v1/compliance/organizations/{organization_id}/security_posture`. Since such a key can name any linked organization, the answer has to come from elsewhere in the same record. Check the `url` field of the `compliance_api_accessed` activity, which names the organization that the request read.